**Q: We have lots of repos still on the v0.x Claude Code Action. My understanding is that they keep running even if we don't migrate this week. True?**

True. According to the migration guide for Claude Code Action (anthropics/claude-code-action), v0.x workflows will continue to work, but with deprecation warnings. The guide adds two points for planning. First, v1.0 is the recommended version for all new workflows, which reference it as `anthropics/claude-code-action@v1` rather than `@beta`. Second, future versions may remove deprecated inputs entirely. Those deprecated inputs include `mode`, `direct_prompt`, `override_prompt`, `custom_instructions`, `claude_env`, `mcp_config` and `timeout_minutes`, each of which has a v1.0 replacement or is handled automatically.